**Listing members who hold any of several roles in the Claude API**

One request is enough to collect the members of several roles, such as the owners and the primary owner role in a Claude Enterprise organization. Each role is supplied as a separate repetition of the same parameter, and the values combine with OR logic: a user is included when their `role` equals any supplied value. That parameter is `roles[]` on List Users (`GET /v1/organizations/users`). Console and API organizations accept a different set of role values than Claude Enterprise organizations do.

```bash
curl -g "https://api.anthropic.com/v1/organizations/users?roles[]=owner&roles[]=primary_owner" \
    -H 'anthropic-version: 2026-10-21' \
    -H "Authorization: Bearer $ANTHROPIC_API_KEY"
```